**`Token exchange failed` in Claude Desktop, provider is Claude Models on Google Cloud (Anthropic managed). What now?**

Compare your OAuth client secret with your OAuth client ID. For this error in Claude Desktop on 3P, the check is whether the configured secret belongs to the configured client ID. In-app Google sign-in, where users click **Sign in with Google Cloud** and finish in the browser, uses an OAuth client, and the ID and secret have to come from that same client. A secret copied from a different OAuth client doesn't match, so replace it with the secret of the client whose ID you entered.